**SOQL functions**

The functions in Salesforce's SOQL query language include a group for dates, such as `CALENDAR_YEAR()`, `CALENDAR_MONTH()`, `CALENDAR_QUARTER()`, `DAY_IN_WEEK()`, `DAY_ONLY()`, `HOUR_IN_DAY()`, `FISCAL_YEAR()` and `FISCAL_QUARTER()`. The Salesforce reference in Anthropic's claude-tag-plugins repository also lists `FORMAT()`, `CONVERTTIMEZONE()`, `convertCurrency()` and `toLabel()`. The last of these, `toLabel()`, returns a picklist's label instead of its API value.

```
SELECT Id, toLabel(Industry) FROM Account
```